Once an MCP client holds a `taskId`, a `tasks/get` read for that ID has to resolve. Servers guarantee this by holding back their response until the task durably exists, and servers running in eventually-consistent environments MUST wait for consistency first. The response subject to this MUST NOT rule is `CreateTaskResult`, the task handle returned for a `tools/call` under SEP-2663, the Model Context Protocol Tasks Extension proposal (created 2026-04-27). As a Final SEP it documents the design as accepted and does not reflect later protocol changes.